**Q: People keep telling me to "just install a plugin" for Claude Code. What actually is one?**

A Claude Code plugin is a directory of components that Claude Code installs and loads as a single unit. The components can be skills, agents, hooks, MCP servers, or other types. A skill is a set of instructions Claude loads when relevant, an agent is a subagent Claude can delegate to, a hook is a command that runs at a point in Claude Code's lifecycle, and an MCP server supplies tools. The word "unit" is the important part: one directory might hold a review skill, a subagent, and a tool server, and installing the plugin brings all of them into Claude Code together.